`GET /v1/sessions/{sid}/threads` lists the threads of a Claude Managed Agents (beta) session, each thread being one agent's context-isolated event stream. `GET /v1/sessions/{sid}/threads/{tid}` retrieves a single thread, and `POST /v1/sessions/{sid}/threads/{tid}/archive` archives one. The Python SDK wraps the three endpoints and sets the `managed-agents-2026-04-01` beta header automatically:

```python
client.beta.sessions.threads.list(session_id)
client.beta.sessions.threads.retrieve(thread_id, session_id=session_id)
client.beta.sessions.threads.archive(thread_id, session_id=session_id)
```

`list` takes the session ID, while `retrieve` and `archive` take the thread ID first and the session ID as a keyword argument.